Should Claude be switched off before Terraform removes a Slack channel from Claude Tag? If you have a restricted compliance configuration, no: removal goes through with Claude on, so leave the setting untouched. In other cases, yes, because the Claude Tag API (beta, Claude Enterprise only) usually rejects the removal while Claude is on in the channel, even if the channel merely inherits that state. The edit belongs in the removal's first `terraform apply` and consists of `enabled = false` in the `settings` of `anthropic_beta_claude_tag_slack_channel`.